**A paralegal who retypes contract clauses**

Priya wants Claude to summarize a lease, and she has been typing clauses into the chat by hand because she never noticed a way to attach the file. Claude has file upload built into the chat box:

1. Click the "+" button at the lower left corner of the chat box.
2. Pick "Add files or photos" in the menu.
3. Select the lease from the files on the device.
4. Click "Open" to attach it.

Two shortcuts skip the menu. Priya can drag the file from its folder and drop it straight into the chat window. For images, such as a screenshot of one signed page, she can copy the image and paste it into Claude from her clipboard.